# Self-test: MIT or Apache 2.0 for Claude SDK packages?

Answer each question about the Claude API SDKs and the `ant` CLI, then read the explanation.

**1. A project pins the Python `anthropic` package to a release below 2.0.0. Which license applies?**
The MIT License. Apache License, Version 2.0 begins with the first releases that use API version `2026-10-21`, and for Python that release is 2.0.0. Anything earlier remains MIT.

**2. Name the first Apache 2.0 release of the `ant` CLI, of `@anthropic-ai/sdk` for TypeScript, and of `Anthropic` for C#.**
They are 2.0.0, 1.0.0 and 13.0.0, in that order.

**3. A C# solution uses `Anthropic.Mcp`. Which release of it carries the new license?**
Its own 1.0.0 release. The same holds for `Anthropic.Bedrock`, `Anthropic.Vertex`, `Anthropic.Foundry`, `Anthropic.Aws` and `Anthropic.GoogleCloud`.

**4. What is the rule for TypeScript's platform packages?**
Each of `@anthropic-ai/bedrock-sdk`, `@anthropic-ai/vertex-sdk`, `@anthropic-ai/foundry-sdk`, `@anthropic-ai/aws-sdk` and `@anthropic-ai/google-cloud-sdk` switches license when it reaches its own 1.0.0.

**5. A Java build depends on several `com.anthropic` artifacts. Are any left out of the change?**
None is. With the Java release for API version `2026-10-21`, the relicensing covers every `com.anthropic` artifact.

**6. How much application code must be edited because of the license?**
None. One task remains, and only for teams that track the licenses of their dependencies: update the entries for these packages.